**Reviewing a teammate's change from `limited` to `unrestricted` networking: approve it?**

Our Claude Managed Agents (beta) sandbox code was getting 400s and 403s from the Claude API about "restricted network access". A colleague changed the environment's networking to `unrestricted` and points out that the error text recommended it.

**Answer:** Ask for a different fix. Some of these Claude API messages may end by suggesting a sandbox with full or unrestricted network access, but you should not change the networking setting to clear them. Under `unrestricted` networking, anything inside the sandbox can leave it. Keep the cloud sandbox `limited` and move the failing Claude API calls out of the sandbox instead. Adding hostnames to `allowed_hosts` is no alternative, since the errors come from the Claude API.